**The `server-side-fallback` beta and `fallback` blocks**

A `server-side-fallback` beta, such as `server-side-fallback-2026-07-01`, is what lets the Claude API accept a `fallback` content block in a request. That block marks where one model handed a refused request to another, and it stays in the assistant turn when the turn is resent. The requirement holds whether or not the new request sets `fallbacks`. Without the beta, the block isn't accepted.